# Review comments on a draft recovery procedure for EFS storage

A platform team drafted these steps for failed deploys of customer-owned storage on Amazon S3, part of Enterprise Frontier Safeguards (EFS, in beta). The setup file and commands come from the Claude Console's **Connect storage** dialog.

```text
1. On a CloudFormation failure, rerun with --debug and share the log.
2. If the bucket name is taken, delete the failed stack and redeploy.
3. On any Terraform failure, apply again until it succeeds.
4. If the bucket already exists, always choose a new name.
```

**Line 1.** Remove `--debug` from every command, because its output can contain your AWS session token. Diagnose with the two read-only commands listed under the deploy command in the **Create in AWS** step, or with the stack's **Events** tab in the AWS CloudFormation console. When the cause remains unclear, send all of the output to your Anthropic account team.

**Line 2.** This is incomplete. The storage destination, the Console's entry for the bucket, must be deleted along with the failed stack. Then connect a new storage destination with a different bucket name.

**Line 3.** Repeating the same apply is right when the first one failed partway, since it creates what's missing. It achieves nothing when another AWS account already has the name, because Terraform creates no resources then. Delete the storage destination, connect a new one with another bucket name, and use the commands that the dialog gives for it.

**Line 4.** Add an exception for Terraform. When your own AWS account has the bucket from an earlier apply, keep the name, and either restore the folder's state or run `terraform import`.